When a wide search through a codebase would crowd your main Claude Code conversation, or when several research questions could be pursued at the same time, the work can go to subagents, which are assistants with separate context windows that report back a summary. Sharing results between two independent sessions is a different need. Because a subagent never leaves the session that created it, Claude Code handles that case with cross-session messaging.